# Worked Example: One MCP Server With Partial Task Support Under SEP-1686

This example follows the design in SEP-1686, the Model Context Protocol (MCP) Tasks proposal created 2025-10-20. The SEP is a Final historical record of the experimental tasks feature in the `2025-11-25` specification, and the current specification may differ from it. A task-augmented request is a normal request carrying task metadata, including a client-generated task ID.

**Setup.** A server supports tasks for tool calls but not for resource reads. The client has no declaration telling it so.

**Request A, a tool call.** The client adds task metadata optimistically. The server creates the task and sends `notifications/tasks/created`, and the client then polls with `tasks/get`.

**Request B, a resource read.** The client adds task metadata again. The server has no task support for this request type, so it disregards the metadata and returns the resource through the original request/response flow. A client that calls `tasks/get` for this task ID handles the resulting error as a sign that support is missing and falls back to the direct response. No complex handshake or feature-detection protocol is involved.

**Request C, a tool call under heavy load.** The SEP allowed for support that varies with runtime conditions such as load or resource availability. If the server does not support tasks at that moment, the client learns this through usage, as in Request B. Such variation is hard to express in capabilities, and the authors saw little benefit in complicating the protocol with declarations for every request type.

**Why Request B was worth augmenting.** The SEP declined to limit async execution to tools. Resource reads can be expensive, prompts can need complex processing, and sampling can involve long user interactions. One async pattern per request type would have fragmented the protocol.